# Questions and Answers: Many Connectors and Length Limits in Claude

**I've connected a lot of services to Claude, and my chats run out of room. Are the two related?**
They can be. Each connector, meaning each connected service, uses part of a conversation's space. The effect is hard to notice with a small number, but a large library can leave less room for your documents, your code, and the conversation history.

**Which setting deals with this?**
Tool access. It controls when and how Claude loads your connectors into a conversation, which helps Claude be more accurate and efficient. It is especially useful once you have added 10 connectors or more.

**Which of its modes should I pick when I hit length limits?**
On demand is the recommended one. Claude first searches for the connectors relevant to your request and loads just those. The mode suits large libraries of 10 or more connectors as well as conversations with length problems. Expect that Claude may need an extra step to find the right connector before using it.

**I have about 40 tools but no length problems. Do I need On demand?**
Not necessarily. For 30+ tools, or with multiple connectors connected, either On demand or Auto is recommended. For 10–30 tools with mixed usage, the recommendation is Auto, the default mode in which Claude decides what to load.

**If I switch one long chat to On demand, do my other chats change?**
No. The selection covers that conversation alone, and you can change it whenever you like.